Viewing is allowed and editing is not: Claude can look at a user's meetings, the summaries and the transcripts, but it has no ability to change anything. That is the access granted when Claude is connected to Vylo, the meeting-recording product in the Claude marketplace. Vylo's listing labels this arrangement "Read-only".